Marcus is designing a server that collects customer reviews for a hotel group, and one step needs a language model to write a short summary. He planned to have the server ask the connected AI application to produce that text on its behalf.

In the Model Context Protocol (MCP), requesting completions through the client is the role of sampling, a client feature. Sampling is deprecated as of protocol version `2026-07-28`, so a new implementation like his shouldn't be built on it.

There is no successor method to switch to: the protocol defines no replacement for requesting completions through the client. New implementations should integrate directly with LLM provider APIs. Marcus therefore has his MCP server call his chosen provider's API itself for the summary step. Elicitation remains available to him as a client primitive, but it requests information from the user.